Seven days is how long the National Domestic Workers Alliance keeps user conversations from its AI tool before deleting them, according to senior director of product Laura Liibbe. She also described a zero data retention policy with Anthropic, admin role limitations built into the platform's foundation, and data minimization, under which unneeded information like legal status is not collected. These choices follow from making privacy the first design constraint for Ask Aya.